Anthropic's eligibility list for Enterprise Frontier Safeguards (EFS) is the versioned list that a platform matches its customers against during onboarding. Access opens after two conditions are met: the platform is approved, and it has accepted the EFS terms. Each version should be downloaded a single time and its ID stored. The API requests for this are identical to those used for zero data retention (ZDR).